# Choosing where to look for Claude Code usage data

Anthropic gives organizations analytics dashboards for Claude Code so that they can see how developers use it, follow adoption and contributions, and judge its effect on engineering velocity. The right place to look depends on your plan and on the question you are asking.

**Your organization is on Claude for Teams or Claude for Enterprise.** Open claude.ai/analytics/claude-code. Viewing it takes the Admin or Owner role.

**You use Claude Code as an API customer through the Claude Console.** Your dashboard is a different one, at platform.claude.com/claude-code. It reports usage metrics, spend tracking and team insights.

**You want to know about Code Review.** Review activity and review spend are reported on Code Review's own dashboard, which is separate from both Claude Code analytics dashboards above.

**You are on Team or Enterprise and need tokens or estimated cost for each person.** There are two routes. One is to configure OpenTelemetry export. The other is to export the spend report from your organization's analytics settings, which breaks down token usage and estimated usage-credit spend by user and by model.

| Question | Where to go |
| - | - |
| How is our Team or Enterprise organization using Claude Code? | claude.ai/analytics/claude-code |
| What are our Console (API) usage and spend? | platform.claude.com/claude-code |
| How active is Code Review, and what does it cost? | The Code Review dashboard |
| How many tokens did each Team or Enterprise user consume? | OpenTelemetry export or the spend report |